**Chain 5 of Claude for Manufacturing: structure and measurement**

Claude for Manufacturing is a plugin in Anthropic's `claude-plugins-official` repository. Its skill `supplier-escape-to-alternate-source` is Chain 5, which links three member skills in order: `ncr-writeup`, `root-cause-capa` and `supplier-quote-request`. The chain starts from a nonconformance traced to purchased material and ends when a person releases a request for quote (RFQ) to alternate suppliers.

The link between quality and purchasing is the supplier-caused flag, whose contract file is `shared/contracts/supplier-caused-flag.md`. The skill calls that file "the only cross-area handoff in the plugin." Because the chain crosses two departments, a single run produces two separate artifacts rather than one page with two sections. Quality receives the corrective action record: the nonconformance write-up (NCR), the containment plan and the 8D. Supply Chain receives the supplier signal and the sourcing package: the RFQ, the missing-items list and the candidate suppliers, with any single-source risk flagged. The run also drafts a cover email per supplier and, where parts reached a customer, an escape notification.

Two metrics belong to the chain. Escape response time is owned by `ncr-writeup`. Time from escape to alternate-source RFQ issued has split ownership: `ncr-writeup` and `root-cause-capa` own the detection and investigation segment, and `supplier-quote-request` owns the sourcing handoff segment.

One interval stays outside the chain's reach, and the skill says so: requalification lead time. A new supplier still has to go through sample parts, first article inspection and PPAP (the production part approval process), and these take as long as they take. The interval that shrinks is the dead time before anyone begins looking for an alternate.